Input data that is known before a job begins can be mounted as part of creating the Managed Agents session. Upload the file first, then describe it with a `BetaManagedAgentsFileResourceParams` that sets `.fileId(file.id())` and `.mountPath("/data.csv")`. In the Anthropic Java SDK, that description is passed to `.addResource(...)` on `SessionCreateParams.builder()`, next to `.agent(agent.id())`, `.environmentId(environment.id())` and `.asyncTools(BetaManagedAgentsSessionAsyncToolsEnabledParams.builder().build())`. The agent has to exist already. The finished params go to the beta method `client.beta().sessions().create(...)`.